**Q: Does Claude Code's warning for dangerous `rm` commands only look at plain commands, or can it see one tucked inside `sh -c`?**

It covers more than plain commands. Claude Code 2.1.261 (September 4, 2026) improved the dangerous-`rm` safety prompt to catch two additional forms: `rm -rf` on positional parameters (shell arguments such as `$1`), and `rm -rf` inside double-quoted `sh -c` scripts. These illustrate the two shapes:

```bash
rm -rf $1
sh -c "rm -rf $1"
```

Note the wording on the second form: the improvement named double-quoted `sh -c` scripts specifically. Both cases were additions to what the safety prompt already caught before that release.